**How the three statements tie together in the 3-statement-model skill**

The 3-statement-model skill, part of the model-builder agent plugin in Anthropic's financial-services GitHub repository, treats integration as a set of differences that must come to zero. Once each sheet has been validated alone, it directs Claude to test four links between the income statement (IS), balance sheet (BS) and cash flow statement (CF):

- Balance sheet balance: Assets − Liabilities − Equity
- Cash tie-out: CF Ending Cash − BS Cash
- Net income link: IS Net Income − CF Starting Net Income
- Retained earnings (RE): Prior RE + NI − Dividends − BS Ending RE, adjusted for stock-based compensation (SBC) or other items as needed

The skill's list of core linkages, which must always hold, goes further. Monthly closing cash less annual closing cash must be zero. Retained earnings appears with SBC written in, as Prior RE + NI + SBC − Dividends − BS Ending RE. The change in Common Stock/APIC (additional paid-in capital) must match Equity Issuance in financing cash flow, and Equity Raised (Year 0) must match Beginning Equity Capital (Year 1). Formula details are kept in references/formulas.md.

Individual cash flow lines have their own ties. Besides cash and net income, depreciation and amortization (D&A) ties to its schedule, SBC ties to the income statement, changes in receivables, inventory and payables tie to the working capital schedule, and capital expenditure (CapEx) ties to the DA schedule.

Each line also carries a prescribed sign. In operating cash flow, D&A and SBC are positive add-backs, a rise in receivables is negative because it uses cash, and a rise in payables is positive because it supplies cash. CapEx is negative in investing cash flow. Under financing, debt issuance is positive, and repayments and dividends are negative.